Switching to a different account or organization in the Claude app on Android erases the counts, lists, and other things you entered in certain widgets. The affected ones are those tied to a connected app (a connector) or to a scheduled task. Those entries live on the device alone and aren't in backups, so copy anything you need before you switch. The feature involved is Claude-made home screen widgets, a beta available on the Pro, Max, and Ultra plans.